**In my HTTP handler, how do I tell that an incoming MCP request is hitting one of my login-required tools? Is the body always one object?**

Don't assume a single object. Anthropic's TypeScript example for lazy authentication, where Claude signs the user in only once a protected tool is called, handles either one JSON-RPC message or an array of them. Its helper returns `true` when any message is a `tools/call` whose `params.name` is a string found in the protected set:

```ts
const PROTECTED_TOOLS = new Set(["get_my_orders"]);

function callsProtectedTool(body: unknown): boolean {
  const messages = Array.isArray(body) ? body : [body];
  for (const msg of messages) {
    if (
      msg &&
      typeof msg === "object" &&
      (msg as { method?: unknown }).method === "tools/call"
    ) {
      const name = (msg as { params?: { name?: unknown } }).params?.name;
      if (typeof name === "string" && PROTECTED_TOOLS.has(name)) {
        return true;
      }
    }
  }
  return false;
}
```